Code can compile, pass its tests and still miss the problem it was written to address. Among AI-generated pull requests, that pattern showed up more often than any other kind of failure in one company's study of its own customer base. The team that ran the study belongs to CodeRabbit, the AI code review platform, and its finding appeared in an Anthropic article published on May 27, 2026.